A freelance developer named Amara inherits a half-finished admin screen for Zoom Team Chat. It has four buttons for "matters", labeled view all, new, edit and remove, and none of them is wired to anything.

The buttons correspond to four operations under the Legal Hold tag of the Zoom Team Chat API, as listed in the Team Chat reference of the partner-built Zoom plugin for Claude:

```
GET    /chat/legalhold/matters             listLegalHoldMatters
POST   /chat/legalhold/matters             addLegalHoldMatter
PATCH  /chat/legalhold/matters/{matterId}  updateLegalHoldMatter
DELETE /chat/legalhold/matters/{matterId}  deleteLegalHoldMatters
```

Listing legal hold matters and adding one both use the path without an ID, with `GET` and `POST` respectively. Updating a matter uses `PATCH` and deleting uses `DELETE`, both on the path that ends in `{matterId}`. The delete operation's summary and operation ID are plural even though its path has a single `{matterId}`.